# Design note: cutting over to a cheaper Claude API configuration

**Scope.** This note covers the path from a configuration that won on the local eval to savings confirmed in production. Keep-or-revert decisions on individual cost changes are made earlier, on eval evidence.

**Evidence bar.** Smaller evals with repeated trials were sufficient for individual changes. The cutover itself uses the published standard: around fifty cases, with at least five trials per configuration.

**Shadow-run.** The winning configuration runs against live traffic before it replaces the current one. Production spend roughly doubles during this period, so the shadow-run is approved separately from the eval budget. The eval stays in operation after cutover.

**Confirmation.** Savings are confirmed after cutover in the usage and cost reports. The confirmation is valid only where the traffic is attributable to this workload, and an API key shared with other workloads can make that impossible.

The before and after readings follow four rules:

1. Both are read from the same API.
2. Both use the same bucket width, a bucket being the time interval that the report aggregates over.
3. Both ends of each range fall on bucket boundaries.
4. `ending_at` is at or before a `data_refreshed_at` value that has already been seen.

**Same-day readings.** Tokens and dollars take different routes on the day of cutover.

| Needed today | Where to read it | Condition |
|---|---|---|
| Tokens | `usage_report/messages` | Console organization, hourly buckets for both sides |
| Dollars | `/analytics/cost` | Its `data_refreshed_at` covers both sides |

No legacy report contains today's dollars, so a same-day dollar comparison waits for `/analytics/cost` to refresh far enough.